Holding their own bucket and key is mandatory for one group of end customers who get Enterprise Frontier Safeguards (EFS) while using Claude through a platform, and the review of Safety Cases falls to each of those customers too. Their platform, meanwhile, has no eligibility list to consult and no marks to set. This division of work applies only when Anthropic has told the platform that its customers apply directly to Anthropic.